The example extraction categories for summarizing a sublease agreement with Claude are six in number. Parties involved identifies who is in the agreement. Property details covers address, description, and permitted use. Term and rent covers the dates and payments. Responsibilities covers utilities, maintenance, and repairs. Consent and notices covers the landlord's consent and notice requirements. Special provisions covers furniture, parking, and subletting restrictions. The set is an illustration of key points a developer might want.